An engineer building a tutoring app on Zoom's Video SDK has the media server's address and is writing the first message for that connection. Her sessions have no meeting identifier, so she is unsure how to fill the fields.

The Zoom plugin's RTMS lifecycle guide, in the anthropics/knowledge-work-plugins repository, shows the media handshake request. RTMS delivers live media over a media WebSocket, and the client sends `msg_type: 3` as soon as that socket opens. The field keeps the name `meeting_uuid` for every product: it holds the meeting UUID for meetings and webinars, and the `session_id` for Video SDK.

```javascript
mediaWs.send(JSON.stringify({
  msg_type: 3,
  protocol_version: 1,
  meeting_uuid: idValue,        // meeting_uuid or session_id
  rtms_stream_id: streamId,
  signature: signature,
  media_type: 9,
  payload_encryption: false,
  media_params: { /* audio and transcript settings */ }
}));
```

The guide's example sets `payload_encryption` to false, and `media_params` describes the format of each requested media type.